Birdwatchers send photos to an identification app, which also stores a regional checklist PDF and a dataset of past sightings. The developer is thinking of switching Claude models and worries that the stored material might work with only one of them.

With the Claude Files API, the file's type decides the matter. Referencing a `file_id` in a Messages request is supported on every model that supports that type of file.

Photos are the simple case, because images are supported on all current Claude models. The bird pictures can go in an `image` block whichever current model is chosen.

The other two need a look before switching. Model support for PDFs is specified with the PDF feature, and support for other file types used with the code execution tool is specified with that tool. The developer confirms the new model against both before moving the checklist and the sightings dataset over.